Opus is Anthropic's powerful model class for reasoning-intensive enterprise tasks. In an article on choosing Claude models dated July 24, 2026, Anthropic said that Opus models consistently rank among leading models on key industry benchmarks. It named two examples: GDPval-AA, a benchmark for knowledge work, and Terminal-Bench 2.1, a benchmark for agentic coding.